# Troubleshooting: Breakdown totals don't match Overview

**Applies to:** the **Analytics** page in the Claude government organization admin portal, where the beta **Breakdown** tab sits alongside the **Overview** tab.

**Symptom:** You look at what seem to be the same days on both tabs, and the totals are different.

**What to know first:** A gap between the two tabs can occur. **Breakdown** totals agree with the Analytics API for identical days, and both of them can differ from what **Overview** shows.

**Check 1: day boundaries.** **Overview** displays times in your browser's time zone, while **Breakdown** counts days in UTC. Suppose your browser is five hours behind UTC. A request made at 8 p.m. local time on Monday happened at 1 a.m. UTC on Tuesday, so **Breakdown** places it in Tuesday even though it was Monday evening for you.

**Check 2: recent activity.** Unlike **Overview**, **Breakdown** runs one to two hours behind. If your range includes the current day, usage from the last hour or two may not appear yet. Check again later, or end the range on an earlier day.

**Check 3: the view you have open.** Outside **Breakdown**, the page shows one kind of seat tier at a time, either **Anthropic-managed tiers** or **Self-managed tiers**. Note which view is selected before you compare figures.

**Confirming a Breakdown figure:** Compare it with the Analytics API for the same days, since those two are the pair whose totals match.